A recruiter with many services connected to Claude likes the idea of loading only what each request needs. Her worry is that Claude will overlook the applicant-tracking service she relies on in nearly every chat.

The option she is weighing is **On demand**, a mode of Claude's Tool access setting. In it, Claude searches for the most relevant connectors (connected services) based on the request, and that works well for most tasks.

A connector that has to be available every time calls for a different arrangement, and she has two. One is to pick **Always available** from the chat's "+" menu, under "Connectors" and then "Tool access," which loads all connectors at the start and uses more conversation space upfront. The other is to set that one connector's access individually.